**Q: I just installed the math-proof plugin for Claude Code. In `/math-proof:siege`, what is the "judge" actually supposed to be doing each round?**

A: The judge directs a structured multi-round attempt at a hard mathematics problem. That is the role given to it by the plan brief, the instructions that the siege skill hands the judge sub-agent at each round's planning step. Every round, the judge composes queries, which are self-contained questions. Each query is sent independently to what the brief calls "a deep reasoning engine with a very large thinking budget", and the results come back as files. Before composing the next round's queries, the judge folds what those files established into a running summary of the attempt.